To keep its history tidy, a log-analysis agent strips everything except tool calls from Claude's replies before the next request. The developer has just added status notes to the interface and wonders whether those can be dropped from the history as well.

They should stay. Progress updates, the notes Claude writes between tool calls, arrive as thinking blocks. In a tool-use loop on the Messages API, Claude's previous response goes back whole as the assistant message, thinking blocks included, followed by the user message with the `tool_result`. A block's visible text is a summary, and the block gives Claude its full note on the next request. In Python, with `tool_use_id` and `result` from the call the app ran:

```python
messages.append({"role": "assistant", "content": response.content})
messages.append({
    "role": "user",
    "content": [
        {"type": "tool_result", "tool_use_id": tool_use_id, "content": result}
    ],
})
```

The next request, for example to `claude-opus-5-5`, again sets `display` to `"updates"` and sends the `thinking-display-updates-2026-08-18` beta.